# Download and extraction limits for hosted plugin files in Claude Code

Claude Code downloads a file from a marketplace operator's server in two situations. The first is when a user adds a plugin marketplace by the URL of its `marketplace.json` catalog, which is a `url` marketplace source. The second is when a user installs a plugin whose catalog entry has an `archive` source, which points to a zip. Each download has its own limits and fails beyond them.

The catalog has the tighter allowance: 5 MiB in size and 10 seconds for the server to respond. A plugin zip may be as large as 256 MiB, and its server gets 120 seconds.

The redirect rules also differ. For the catalog, a redirect that crosses to a different origin must use `https://` and may not lead to a loopback, link-local or cloud-metadata host, which rules out a move from `https://` to `http://`. For a zip, those two requirements apply to every redirect target, and no more than five redirects are allowed.

A zip faces a second set of checks after it downloads. The install fails if the archive holds more than 100,000 files and directories, if any single file exceeds 512 MiB uncompressed, if the total exceeds 1 GiB uncompressed, or if the uncompressed content is more than 50 times the size of the zip.

Breaking one limit is enough. Consider a 4 MiB zip that expands to 300 MiB. It is far below the 256 MiB download cap and the 1 GiB total, yet its content is 75 times the size of the zip, so the install fails on compression ratio.